**Longtime Claude Code CLI user here. Where did `--model`, `--permission-mode`, `--verbose` and `--resume` go in the Claude Desktop Code tab?**

Each one became a control in the interface:

- **`--model` and the `ANTHROPIC_MODEL` environment variable:** use the model picker in the row under the prompt box. The same picker lets you change the model in the middle of a session.
- **`--permission-mode`:** use the mode selector.
- **`--verbose`:** switch to Verbose view mode.
- **`--resume` and `--continue`:** click a session in the sidebar, or type `/resume` in the prompt box to pick up a session that you started from the CLI. That command is available in local sessions, not in SSH, WSL, or cloud sessions.